**Troubleshooting notes for Claude Code 2.1.318**

Each entry pairs a symptom with what Claude Code 2.1.318 changed about it.

**Symptom: a session on a network file system starts without its MCP servers and trusted folders.**
The configuration file can be wrongly reported as missing. From 2.1.318, the session looks again in that case, so fewer sessions start this way.

**Symptom: settings or the login vanish on a shared network home directory.**
Saves there could delete `~/.claude.json`, settings files or the stored login, empty them briefly, or replace them with a near-empty or older copy. Version 2.1.318 makes these outcomes less frequent.

**Symptom: the IDE extension is missing or out of date after launching Claude Code in the IDE's terminal.**
This follows from a change in 2.1.318: Claude Code started in an IDE terminal neither installs nor updates the extension. Use the editor's extensions view, or open a terminal outside the IDE and run this command in Claude Code:

```
/ide
```

**Symptom: an MCP tool call fails because the tool is not loaded yet.**
In 2.1.318 such a call returns the tool's input schema.

**Symptom: a tool in a cloud session cannot locate a browser.**
The 2.1.318 changelog added the usual Chrome names to cloud sessions. Tools other than Playwright can reach the built-in Chromium by way of `google-chrome` and `CHROME_PATH`.